**Q: In C#, I can't find a request option for handing `BetaFallbackState` to Claude's refusal fallback handler. Where does it go?**

A: C# passes it through a scoped block. With the client-side refusal fallback middleware (beta), named `BetaRefusalFallbackHandler` in the Claude C# SDK, you create the state object and then make your call inside a `using` block:

```csharp
var state = BetaFallbackState.Create();
using (state.Use())
{
    // beta Create a Message call
}
```

The Claude Python SDK follows the same pattern for its `BetaRefusalFallbackMiddleware`, using a `with` statement:

```python
state = BetaFallbackState()
with state:
    ...  # beta Create a Message call
```

In Python you call the class directly, while C# uses the `Create()` method and then `state.Use()`.